To give a Docker Compose install the correct tunnel's connect token while fixing a wrong MCP tunnel ID in Claude Enterprise, enter it at the prompt of this command in the deployment directory:

```bash
(
  sudo -v && printf 'Connect token: ' && read -rs TOKEN; echo
  [ -n "$TOKEN" ] && printf %s "$TOKEN" |
    sudo install -m 0400 -o 65532 -g 65532 /dev/stdin data/connect-token &&
    sudo ls -l data/connect-token
)
```

The token lands in `data/connect-token`, mode `0400`, with `65532` as both owner and group. A nonzero size and the current time in the listing mean the write worked. For research preview tunnels, this applies from release 3.0.0.